**Managing customers sounds like an admin job, so I've been hunting under `client.beta.organization` for a way to add one. Am I in the wrong place?**

You are. End customers on the Claude API are registered as user profiles, which are a separate API from the Admin API. The method is `client.user_profiles.create` in the Python SDK and `client.userProfiles.create` in the TypeScript SDK. Either one returns a profile object, and its `id` is what you attach to that customer's requests.

```python
profile = client.user_profiles.create(name="Example Corp")
print(profile.id)
```

The credential differs too. Use a Developer API key or a token with the `workspace:developer` scope, from a person or service account with the developer role or higher, rather than an Admin API key. Save the returned `uprof_` ID on your customer record, because the call isn't idempotent.